A law lecturer preparing a seminar needs two paragraphs from a very long Lithuanian judgment and one passage from a lengthy legal document. She has the judgment's case number and the document's title, and little time to read either in full.

Pulling specific passages from long documents is one of the things the Vasara plugin for Claude offers. Three of its tools search chunks, meaning pieces of a text, within a court case or document: `search-chunks-from-court-case-by-number`, `search-chunks-from-document-by-id` and `search-chunks-from-document-by-title`. Their names show how the text is identified, by case number, by ID or by title. Her judgment matches the first tool and her titled document matches the third. Vasara searches Lithuanian and EU case law and legislation, is read-only, and requires a free or paid Vasara account.